`deals-crm` is a component of the ActiveCampaign plugin for Claude that manages the sales CRM (customer relationship management system) in ActiveCampaign. Its scope covers deals, pipelines, stages, deal notes, owner assignment and custom objects. Among the uses given in the plugin's marketplace listing are creating or updating deals and building or reorganizing a pipeline.